Aisha's Claude Code plugin asks each user for an API address at setup. She added a background status check that inserts that address with `${user_config.api_url}`, and the check never starts.

Her check is a plugin monitor, a shell command that runs in the background and sends what it prints to Claude as notifications. A monitor's `command` never gets `${user_config.*}` values, the ones a plugin collects through its `userConfig` key, and a monitor that references one doesn't start. Reading `CLAUDE_PLUGIN_OPTION_<KEY>` is no way around this, because monitor processes don't receive those variables either.

The `command` does get the plugin path variables, such as `${CLAUDE_PLUGIN_ROOT}`, and `${ENV_VAR}` values from the environment. Aisha can have users set an environment variable such as `API_URL` and reference `${API_URL}` in the monitor's `command`.